**Getting a refusal back although fallbacks were configured**

A streamed Claude request can still end in a refusal with three fallback entries listed. One cause is that all three fallback requests failed. Each failure moves things along: the entry is skipped and the refusal's credit token, the value attached to retries, passes to the following entry. With none left, the refusal is what reaches your code. That sequence is the streaming behavior of the client-side fallback middleware, a beta in the Python, TypeScript, C#, Go, Java, PHP, and Ruby SDKs.